Whether your next task still needs the saved conversation decides how to answer Claude Code's "Resume this conversation?" dialog (Pro, Max, and Ultra plans). When the task depends on that conversation, pick **Resume**. For work that doesn't, pick **Start a new conversation**: its first message falls outside the dialog's estimate of 5-hour usage limit share, and the saved conversation stays reachable through the `/resume` command. Earlier work can also be referred to from the new conversation, provided the option states that Claude can look up this conversation.